`config.json` is the credentials file in the Windows Meeting SDK quick start of the partner-built Zoom plugin in Anthropic's knowledge-work-plugins repository. It has four keys: `sdk_jwt` for the JWT token, `meeting_number`, `passcode` and `zak`. The skill's sample uses placeholder values and leaves `zak` as an empty string:

```json
{
  "sdk_jwt": "YOUR_JWT_TOKEN",
  "meeting_number": "1234567890",
  "passcode": "password123",
  "zak": ""
}
```